# Interview questions on who can be charged under Linked billing

These prompts test a back-end candidate's grasp of Linked billing, a beta feature of Claude Platform OAuth on the Claude API.

**"Which account can charge a linked customer?"**
A strong answer names the app's operator service account, a non-human account in the developer's Claude organization. No other account can bill linked customers. The candidate should add that a customer's own OAuth access token counts as that account, with a narrower reach: it can bill that one customer and no other.

**"A request from the operator service account sets `anthropic-user-profile-id` and nothing else about billing. Who pays?"**
The developer does. The header only identifies the user profile, the record standing for the linked customer. The payer comes from `billing_policy` in the body.

**"Read these two body fragments."**

```json
"billing_policy": { "bill_to": "self" }
```

```json
"billing_policy": { "bill_to": "user_profile" }
```

The first charges the developer and the second charges the linked customer. Using both across a customer's traffic splits the cost between the two parties.

**"The customer's credit can't cover a `user_profile` request. Does the developer get the bill?"**
No. The Claude API refuses the request and never switches the payer. A reached spend cap or spend limit, or an ended connection, produces a refusal as well. To serve the user anyway, the back end resends the request as developer-paid.

**"When do `self` and that resend stop being options?"**
They stop when Anthropic has limited the developer's organization to billing customers. Such an organization can't pay for requests itself.